**The loop will be rewriting text our customers read. Keep the default settings?**

*We're hill-climbing the canned welcome messages in a Claude-powered assistant against an eval. Everyone says the default flow is the quickest.*

For this job, switch away from it. By default, `/claude-api hillclimb` applies each round's change and lets you review the outcome afterward. The recommended setup differs when the thing being edited is one of these:

- customer-facing copy
- legal, medical or regulated content
- anything you said a human must own

In those cases, have each round's diff shown for a yes/no before the round runs. Welcome messages are customer-facing copy, so they fall in the first group. Make the choice when you approve the plan, and it gets recorded as `approve_each_round` in the loop's state file, `_state.json`.